**Reference: environment variables whose effect changed in Claude Code 2.1.354**

An environment set up for an older Claude Code release may behave differently on 2.1.354. These entries say what each variable does in that version.

**`CLAUDE_CODE_EXTRA_BODY`**
If this variable sets thinking to `disabled` or to `between_tools`, Sonnet 5.6 gives an error. Anthropic's changelog marks this as a breaking change to `sonnet`. There are two ways out: remove the thinking setting, or pin Sonnet 5.5, a model that accepts `between_tools`.

**`CLAUDE_CODE_RETRY_WATCHDOG`**
On Amazon Bedrock, requests sent with betas off or following a failed stream were changed to retry less and to wait as long as 15 minutes. That holds unless this variable is set.

**`CLAUDE_STREAM_IDLE_TIMEOUT_MS`**
A value of `300000` undoes the Bedrock waiting change just described.

```bash
CLAUDE_STREAM_IDLE_TIMEOUT_MS=300000
```

**`OTEL_LOG_ASSISTANT_RESPONSES`**
In detailed beta tracing, the value `0` now also leaves the attribute `response.model_output` off request spans. Anyone who needs the attribute unsets the variable or sets it to `1`.

```bash
OTEL_LOG_ASSISTANT_RESPONSES=0   # response.model_output left off request spans
OTEL_LOG_ASSISTANT_RESPONSES=1   # attribute kept
```

**`DISABLE_PROMPT_CACHING` and per-model variants**
When this variable, or a per-model one such as `DISABLE_PROMPT_CACHING_OPUS`, turns prompt caching off, VS Code shows a warning that was added in 2.1.354. The warning is dismissible.